A dental clinic's office manager asks the clinic's developer what can be done with phone messages left after hours, because she wants them handled from the front-desk app. The developer needs the full menu before promising anything.

The Zoom Phone API reference in the rest-api skill of the Zoom plugin for Claude (in the GitHub repository anthropics/knowledge-work-plugins) answers this. Its Voicemails tag holds 7 operations: listing one user's voicemails, listing the account's voicemails, getting voicemail details from a call log, getting details by voicemail ID, downloading a voicemail, deleting one, and updating its read status.

Every path is appended to the base URL `https://api.zoom.us/v2`, so the account-wide list is:

```
GET https://api.zoom.us/v2/phone/voice_mails
```

Scopes are defined per operation, so the developer should check Zoom's API Hub page for each operation's exact scopes before implementation.